Before approving a reference assistant for its designers, an architecture firm wants a rough forecast. The developer knows the file sizes of the pages and reports that staff usually link, but has no idea how kilobytes turn into a bill.

With the web fetch tool on the Claude API, fetching carries no additional charge, so the forecast is a token estimate. Typical content runs as follows:

* An average webpage of 10 kB uses about 2,500 tokens.
* A large documentation page of 100 kB uses about 25,000 tokens.
* A research paper PDF of 500 kB uses about 125,000 tokens.

All three examples work out to roughly 250 tokens per kB. A task that reads two average webpages and one large documentation page would therefore add about 30,000 tokens, billed at standard token rates. The tool's `max_content_tokens` parameter sets a limit against oversized content.